**I always assumed OpenTelemetry baggage only travels between my own microservices. It wouldn't go out on a Claude call, would it?**

It can. Baggage is a set of key-value pairs carried in a request's W3C `baggage` header. On every request to the Claude API, the Anthropic SDK hands header writing to the propagator your application registered with OpenTelemetry. When that propagator writes baggage, your baggage entries are sent to the API along with trace context headers such as `traceparent`.

The fix, if you don't want that, is in your propagator setup: register only the W3C trace context propagator. Trace context still reaches the API, and baggage stays out of the requests. Keep in mind that baggage is also how a `user.id` value gets onto Claude API spans, so leaving it out removes that route.